An Anthropic SDK client needs no constructor arguments to act through an `org:admin` federation rule; in Python, `anthropic.Anthropic()` is enough. Four environment values identify the rule, the organization, the rule's target service account and the identity token. A leftover API key or auth token would override Workload Identity Federation, so clear both.

```bash
export ANTHROPIC_FEDERATION_RULE_ID=fdrl_...
export ANTHROPIC_ORGANIZATION_ID=00000000-0000-0000-0000-000000000000
export ANTHROPIC_SERVICE_ACCOUNT_ID=svac_...
export ANTHROPIC_IDENTITY_TOKEN_FILE=/path/to/jwt  # or ANTHROPIC_IDENTITY_TOKEN
unset ANTHROPIC_API_KEY ANTHROPIC_AUTH_TOKEN
```

A rule enabled for several Claude workspaces, or for all of them, is the one case that also requires `ANTHROPIC_WORKSPACE_ID`.